An agent that cleans up duplicate contacts in a sales database loops through many Claude API calls per batch. Its maintainer plans to restructure the loop, merging several steps, and assumes that a tidier loop has to be a quicker one.

A loop change can move seconds either way, making the task shorter or longer. That is one reason no latency lever, meaning any change made to cut the wait, is treated as free on the Claude API. Call count is only one term of task time, alongside time to first token, output tokens, output speed and time outside the model, and the equation linking them is approximate.

He should time the old and new loops in the same run, on the same batches, across the whole task. The restructuring counts as a win only if the wait fell and the project's eval shows quality held.